# Why a plugin that works in the terminal needs checking elsewhere

Priya builds a Claude plugin, a folder packaging skills, connectors, commands and agents, for her company's sales team. She has tried it only in her terminal, where everything appears. The sales reps will use it in the browser.

She should test the plugin on every surface her users will use: Claude Code, claude.ai and Cowork. Claude apps differ in which components they load. Skills and commands load everywhere, but agents and hooks load in Cowork and Claude Code, and chat ignores them without an error, except in a conversation with the unified Claude experience that combines chat and Cowork. A local MCP server, one the app starts as a command, is ignored by chat.

For Claude Code she runs `claude --plugin-dir` with the folder path. For claude.ai and Cowork she uploads a zip to her own account.